Hiroshi, an embedded developer, has a brightness value and two color values for a pixel from a Zoom Video SDK frame. He wants to turn them into red, green and blue by hand and needs the exact arithmetic.

The Zoom plugin's Linux Video SDK guide uses the ITU-R BT.601 formula. It subtracts 16 from Y and 128 from each of U and V, combines the results with integer coefficients, and shifts right by 8:

```cpp
int C = Y - 16;
int D = U - 128;
int E = V - 128;

int R = (298 * C + 409 * E + 128) >> 8;
int G = (298 * C - 100 * D - 208 * E + 128) >> 8;
int B = (298 * C + 516 * D + 128) >> 8;

R = std::max(0, std::min(255, R));
G = std::max(0, std::min(255, G));
B = std::max(0, std::min(255, B));
```

The final three lines clamp each result to the range 0–255, which Hiroshi does before storing the values as `unsigned char`.